**How do I confirm our admin console settings actually reached someone's Claude Code?**

Ask one developer who is signed in to your organization to start `claude` and then run `/status` inside Claude Code. In the output, find the **Setting sources** row. It should include `Enterprise managed settings (remote)`. That label doesn't mention the Enterprise Admin Console, but it is the name Claude Code uses for the settings you saved there. Seeing it in the row tells you that Claude Code on that computer has picked up your console settings. The same `/status` output has further rows for your provider, base URL, and telemetry, which are worth reading while the developer has it open.